New mail settings are saved, and the developer of a real-estate listing assistant assumes the job is finished. His agents run on self-hosted Claude Managed Agents, and he has just changed the SMTP host and added the company's own certificate authority so that alert emails can go out.

One step remains: restarting the server. A restart is required after editing the email settings, and it is required after configuring the server to trust your own certificate authority.

Timing deserves a thought, because a restart fails a risk detection check that is running. Risk detection is the feature whose daily check looks for new high-risk sessions and emails the results, so he picks a moment when no check is in progress.

On Docker Compose, the restart command is `docker compose up -d --force-recreate cma-server`. On Kubernetes, he follows the procedure for applying a change to the settings file.